The `anthropic-read` policy is attached to `anthropic-efs-${RoleDigest}-read` (RoleDigest is the 20-character value unique to the stack) in Anthropic's Enterprise Frontier Safeguards (EFS) CloudFormation template for a customer-held Amazon S3 bucket. It allows `s3:GetObject` and `s3:GetObjectVersion` under `slab/`, `media/` and `slab-manifest/` and their `safeguards-data/` counterparts. It allows `s3:ListBucket` and `s3:ListBucketVersions` only for these prefixes:

```yaml
s3:prefix: ["slab/*", "safeguards-data/slab/*", "media/*", "safeguards-data/media/*", "slab-manifest/*", "safeguards-data/slab-manifest/*"]
```

Its one KMS grant is `kms:Decrypt` on the bucket's key, through S3 only.